**Cropping my original with Claude's rescaled boxes: are they guaranteed in bounds?**

No guarantee comes with them, so add a clamp. A point Claude returns can land slightly outside the image, and scaling carries the overshoot onto your original. Limit x and y to the resized image's width and height (the size Claude processed) before you rescale.

For a 1075x1520 upload on a standard-resolution-tier model, the resized size is 924x1307. A returned x of 930 would map to roughly 1082, past the original's right edge. This Python version prevents that:

```python
resized_w, resized_h = 924, 1307
x, y = 930, 1310
x = min(max(x, 0), resized_w)
y = min(max(y, 0), resized_h)
print((x / resized_w * 1075, y / resized_h * 1520))  # (1075.0, 1520.0)
```

The clamped point maps to the original's edge at most.